`claudeCode.systemNotifications` turns on optional system notifications that Claude Code 2.1.354 added to the new look in VS Code. They are for moments when Claude needs the user while the user is in another window. Version 2.1.354 also added a dismissible warning in VS Code that appears when `DISABLE_PROMPT_CACHING`, or a per-model variable such as `DISABLE_PROMPT_CACHING_OPUS`, turns prompt caching off.